A lowercase `us` does not fit the form the Claude API requires for an end customer's country on a user profile (beta), while `US` does. Validation looks for two uppercase ASCII letters and nothing more, although the intended value is an ISO 3166-1 alpha-2 code. The code should describe where the entity is, as determined by the platform, rather than where the platform is. This value goes in the optional `country` field inside `external_user_details` when calling `POST /v1/user_profiles`.